**Q: My Zoom App returns `PERMISSION_DENIED`. Adding the scope in the Marketplace should be all I need, shouldn't it?**

That may cover only half of it. In the Zoom Apps SDK, `PERMISSION_DENIED` means a missing capability or scope, and the error code table in the Zoom plugin's troubleshooting guide (in Anthropic's knowledge-work-plugins repository) says to add it in both places: the capabilities passed to `config()` and the Marketplace scopes.

Two related symptoms each point to one of those places. An API call that fails silently indicates a missing OAuth scope, which you add in Marketplace > Scopes tab. A failing `runRenderingContext` call indicates a missing capability, fixed by adding `'runRenderingContext'` to the `config()` capabilities.